**Who the wizard's v1 default is for**

Some Microsoft Entra tenants have existing app registrations that emit v1.0 tokens, and the Claude Console's **Connect workload** wizard assumes that case when you open the **Microsoft Entra** tile. An Azure Kubernetes Service (AKS) workload whose Claude API audience issues v2.0 tokens, with `"ver": "2.0"` in the decoded claims, falls outside that assumption. The control that decides this is the **Token issuer** selector: change it from v1 to **v2.0 (login.microsoftonline.com)** while registering the federation issuer.